The `always_ask` permission policy in Claude Managed Agents (beta) holds a tool call until it is approved, and every tool that can move money belongs under it. That covers tools for payments, withdrawals, transfers and payouts. Neither `auto`, where the server evaluates the call, nor `always_allow` is appropriate, because a person should approve each call. If the tool is a custom tool, meaning one your application executes, your code must wait for that person's approval before it runs the call.

```json
"permission_policy": {"type": "always_ask"}
```